An auction house drafts its lot descriptions with Claude Opus 5.6. The engineer who maintains the tool went looking for an in-depth Anthropic document devoted to that model alone, spotted single-model titles for Claude Opus 5.5 and Claude Opus 5, and assumed the 5.6 one had yet to appear.

It is already listed, under a title with two names: the Claude Opus 5.6 and Sonnet 5.6 System Card. A system card holds Anthropic's detailed documentation of a Claude model, and this one covers both Claude Opus 5.6 and Claude Sonnet 5.6. The address is:

https://www.anthropic.com/document/claude-opus-5-6-sonnet-5-6-system-card

Both model names appear in that URL, Opus first, after a `/document/` segment. The engineer can also reach it from the Claude Platform "Model cards" page at https://platform.claude.com/docs/en/resources/overview.